To get a resumed Claude Code session back under a custom agent's tool restrictions, start by checking workspace trust. A project-scoped agent in an original directory you haven't trusted isn't searched for there, so launch Claude Code in that folder one time, accept the trust dialog, then resume. If the file is gone, put it back at `.claude/agents/<name>.md` in the session's project, or at `~/.claude/agents/<name>.md` for a personal agent. Passing `--agent <name>` with an existing agent switches the session to that agent. Each of these addresses the warning that the agent is "no longer available".